# Meeting notes: sorting a news app's prompts before a model change

**Context.** A hypothetical news app calls Claude Opus 4.5 through the Claude Messages API on an Anthropic-operated platform, where that model is deprecated and Claude Sonnet 4.5 is already retired, so requests to Claude Sonnet 4.5 all fail. Partner-operated platforms decide their own retirement dates. Three of the app's prompts end in a prefill, a developer-written `assistant` message in the last position of `messages`.

**Can the prefills carry over?** No. The recommended replacements for both models don't take one. The team is evaluating `claude-opus-5-6`, which returns a 400 error for a prefill, as does every model outside the Claude 4.5 and earlier group. The API version has no bearing on this. The sample `assistant` turns in the middle of each prompt can stay, since only a final one is a prefill.

**Agreed rewrites.** All three requests will finish with a `user` message.

| Prompt | Old prefill | Replacement |
| --- | --- | --- |
| Topic tagger | `{"topic": "` | Structured outputs, with an `enum` of topics in the JSON schema |
| Bulleted digest | `-` | A description of the format in the system prompt |
| Headline writer | `Headline:` | A system prompt request for a direct answer |

**Caveats raised.**

- The `enum` holds the tag to the listed topics, except for capitalization on Claude 5.5 and earlier models.
- The tagger has to lose its prefill in the same change that adds the schema. On Claude 4.5 and earlier models, a request carrying both a prefill and `output_config.format` fails with a 400 error.